Public scores for a newly released model reveal little about how it handles a particular scientist's tasks, and new releases are frequent. A repeatable test built from one's own work answers the question in minutes: is this model better at what I do? Building such a personal benchmark is the goal of "Set benchmarks for the progress that matters to you", part of Claude Academy's AI Fluency for Scientists (beta) course.